A Claude Mythos 5.1 harness without the `compact-2026-09-04` beta has two ways to carry on after it swaps history: strip thinking from the turns it keeps, or send `drop_block` from the swap onward so the Claude API discards mismatched `thinking` blocks instead of failing. Counting the drops first informs the choice. This situation arises whenever the client truncates on a rolling basis, rewrites a pinned document each turn, or compacts in the background or with a kept tail, the Tier 3 recurring causes under preserved thinking.